**Same agents, same traffic, but our inference bill rose after going from 0.18.0 to 0.20.0 of self-hosted Claude Managed Agents. Where should I look?**

Start with tool use, which got more expensive in two ways in 0.20.0. Each `web_fetch` call gained an extra model request, and your inference provider bills for it. Agents that fetch many pages pay that on every call.

MCP tools are the second place. A model request can carry up to 256 KiB more of the tools' input schemas than before. That affects reliability as well as cost, since a request that overflows the context window ends the session. Trim each agent's configuration so that only the MCP tools it needs are enabled.